**Q: We set `CLAUDE_CODE_DISABLE_EXPERIMENTAL_BETAS=1` across our machines. Does that affect auto mode in Claude Code?**

It can. Before February 16, 2027, setting `CLAUDE_CODE_DISABLE_EXPERIMENTAL_BETAS=1` while leaving `CLAUDE_CODE_AUTO_MODE_SERVER` unset makes Claude Code stop asking the server for classifier review. There are exceptions to this, covered in Claude Code's guidance on disabling pre-release capabilities.

Server-side classifier review is the arrangement in which the server checks auto mode's actions as part of the session's model requests, in place of Claude Code sending its own classifier requests. The date matters for planning: to keep auto mode working from February 16, 2027, update to Claude Code v2.1.345 or later and check that your sessions use server-side review. Otherwise you can see permission prompts or denials for actions auto mode would check.